**Our job runner marks a task successful whenever the Claude Managed Agents session turns `idle`. Sound reasonable?**

It will record false successes. With outcomes in Managed Agents (beta), where a grader scores the agent's work against your rubric, `idle` follows good and bad verdicts alike. A `span.outcome_evaluation_end` event with `result: "satisfied"` is terminal for that outcome and sends the session to `idle`. A result of `failed` sends it to `idle` too.

`failed` reports that the rubric fundamentally doesn't match the task. A contradiction between the outcome's `description` and its `rubric` is one example: the description asks for an .xlsx model while the criteria require a slide deck. Have the runner read `result` before marking anything, and when it sees `failed`, compare the description and rubric and fix the mismatch.